Domain claims and moves of personal account data into an organization can affect what an integration sees about a member. Some members who went through a domain claim, or who began such a move, look as though they have no saved instructions, even after they save fresh ones. The instructions are being withheld, a behavior that started on January 5, 2027 in the Compliance API's user preferences endpoint, which is in beta.